Gumroad's engineers did not all adopt Claude at once. Anthropic's case study says some were initially reluctant to switch to an Integrated Development Environment (IDE) that supported Claude, though every engineer has since made the move. CEO Sahil Lavingia explained how he persuaded them: "There's no way to know how delicious something is without tasting it. To achieve that, I had to do a little 'Founder Mode' — but it did not take more than a couple months for the entire team of 30+ people to be on board."